An accidental edit to your real checkout is possible while Claude agents write fixes for vulnerability findings, even though the drafting is meant to take place in a scratch copy of the repository. For that reason, run `git status` as soon as a patch job finishes, so that you can see whether any of your own files changed. This check belongs to the fix flow of the Claude Security plugin in Claude Code, which you start with **Suggest patches** or a request like "fix finding F3".